Kenji leads a backend team whose developers pick up tool servers from repositories and documentation pages. He keeps a spreadsheet of what was installed, but it never shows which commands actually ran. SEP-1024, a Final Model Context Protocol (MCP) proposal created 2025-07-22, addresses this for MCP clients with one-click local server configuration. It says the required consent dialog helps against supply chain attacks because it makes the installation commands for a local MCP server visible. Before anything executes, the client must display the exact command without truncation, plus every argument and parameter, so each developer can inspect it and cancel. Only new installation flows need this consent, and servers already installed keep working normally. Risks remain, since a crafted command can appear legitimate. Kenji should check the current MCP specification, because SEP-1024 omits changes made after finalization.